If the employee who approved a vendor's app later leaves the company, the company's link for paying Claude usage stays intact, because the organization owns the connection. Creating that link in the first place takes a person with the Billing or Admin role in the customer's Claude organization, who approves the app on Claude's approval page. Under Linked billing (beta), the way to reach that page is the "Link your Claude organization" button inside the developer's product.